**Our self-hosted Claude Code sessions finish with edits never pushed, and the Create PR button is greyed out. Is something broken?**

Nothing is broken. Anthropic-hosted cloud sessions run a `Stop` hook, a hook that fires when Claude finishes responding, that prompts Claude to commit and push. The runner in a self-hosted environment (public beta on Team and Enterprise plans) doesn't install one. Add the reference script, `stop-hook-nudge.sh`, which prompts Claude once per turn when the project directory has uncommitted changes or unpushed commits. That keeps work from being lost when an idle session is released. It also gets the branch onto the remote, which the **Create PR** button on claude.ai/code needs before it becomes active. The hook only prompts, so the session still needs a git identity and push credentials.